**Q: First time building a market definition slide. What does Anthropic's pitch-deck skill expect to see on one?**

The pitch-deck skill of the Pitch Agent plugin, in the `anthropics/financial-services` repository, answers this in its Content Mapping Reference. A market definition slide typically has four content areas: the segments included in scope, with examples or key players; the segments excluded from scope, with examples; the market definition text; and a scope rationale or justification. The reference also gives one formatting principle for this slide type. Because the included and excluded lists are parallel sections, they should use matching formatting. These are typical contents, and the reference says the template's actual structure should always be followed if it differs.